**I'm new to hooks in Claude Code and there are a lot of event types. I was thinking of starting with just one that formats files after Claude changes them. Is that a sensible first step?**

Yes, it matches what Anthropic advises. Its December 11, 2025 article on configuring Claude Code hooks says to start with one simple hook that solves an actual friction point in your workflow, and to expand based on what you learn once it works. A hook is a shell command that runs automatically when a chosen event occurs in your session. The article names a PostToolUse formatter hook as a good first choice because the feedback is immediate and visible. That hook runs your formatter for you, so you no longer run it by hand after every file change.